Before letting his two junior developers install a plugin for connecting Claude to outside systems, Tomás, a technical lead at a design agency, wants an inventory of what it contains and how the parts relate.

The plugin is `mcp-server-dev`, from Anthropic's `anthropics/claude-plugins-official` repository, and it holds three skills that compose into a full build path for MCP servers:

- `build-mcp-server` is the entry point. It examines the use case, makes the design choices and routes to a specialized skill.
- `build-mcp-app` adds interactive UI widgets rendered inline in chat.
- `build-mcpb` packages a local stdio server with its runtime.

The three are meant to work together. Tomás's developers start at `build-mcp-server`, which hands off to `build-mcp-app` or `build-mcpb` when the recommended path is an MCP app or an MCPB.